When a Zoom API call returns a 429 error, the recommended handling is exponential backoff, with the wait growing after each retry. An integration can also read its remaining quota from the response headers. Stricter limits apply to the create and update meeting endpoints, which fall in the "Heavy" class. These recommendations appear in "Known Limitations & Quirks", a reference within the partner-built Zoom plugin in Anthropic's knowledge-work-plugins GitHub repository.